**Six files for one scheduled agent**

Six resource files describe everything that the Daily brief quickstart runs on Claude Managed Agents. Two of them are memory stores, and the remaining four are the agent, the environment, the credential vault and the deployment. All six are reconciled by `ant apply`, and they sit together in the folder `agents/daily-brief/` of the quickstart, which is part of the anthropics/claude-quickstarts repository on GitHub.